A business owner who wants to sort transactions into categories, reconcile accounts, or handle bills in QuickBooks while working in Claude can do so through a plugin. That plugin is Intuit QuickBooks in Claude, and the work it does happens in the user's QuickBooks books. It runs on Claude web and desktop in the United States, on every Claude plan, although the QuickBooks plan determines some features and Team and Enterprise users need an Owner or Primary Owner to add the plugin and connector beforehand.